**Q: Our designers need to bring their work over from claude.ai/design before it closes. As the Enterprise admin, what do I have to leave enabled so the move works?**

Keep two things on for your organization: Artifacts and Design systems. A project or design system that moves from standalone Claude Design into Claude becomes an artifact, which is why those settings are needed. Both are in Organization settings > Artifacts, with Design systems listed under Templates.

That requirement covers Team and Enterprise plans alike. If your Enterprise plan uses custom roles, the organization-level settings aren't enough, because each user's role needs Artifacts and Design systems too. Standalone Claude Design closes on December 14, 2026.